Service account workspaces in the Claude API

The Claude API's beta API reference, under organization service accounts, documents a small group of endpoints titled Workspaces. The group has three operations: Add Workspace To Service Account, List Workspaces For Service Account, and Remove Workspace From Service Account. Each one identifies the service account through a `{service_account_id}` segment in its path.

Adding and listing use the same path and are told apart by the HTTP method. A `POST` adds a workspace to the service account, and a `GET` lists the workspaces for it:

```
POST /v1/organizations/service_accounts/{service_account_id}/workspaces
GET  /v1/organizations/service_accounts/{service_account_id}/workspaces
```

Removal has a longer path, because the workspace being removed is named in the URL through a final `{workspace_id}` segment, and the method is `DELETE`:

```
DELETE /v1/organizations/service_accounts/{service_account_id}/workspaces/{workspace_id}
```

Authentication is identical across the three operations. A caller must present an OAuth access token that carries the `org:admin` scope. Admin API keys are not accepted on any of them, and this holds for the `GET` listing as much as for the `POST` and the `DELETE`. A request that only lists a service account's workspaces therefore needs the same scoped token as a request that adds or removes one.